A cost analyst notices that the recorded run time on work order WO-87412 works out to 0.1167 hours per piece, exactly the 7.00-minute planned standard. He suspects it may not be a real measurement and asks how much weight it gets in a quote.

In the consolidated dataset contract of the claude-for-manufacturing plugin (anthropics/claude-plugins-official), that example row on the `operation_actuals` tab carries an `actuals_confidence` of `probable_standard`, with the comparison printed in `confidence_reason`. Such a row stays on the tab and is still shown, but it is never ranked above a geometry-derived estimate.

A second rule applies when `actual_setup_hours` is null. The split between setup time and run time is then unknown for that work order, and it is never re-amortized as if it were known.